**Where the operating steps live for the self-hosted sandbox demos**

A platform engineer at a logistics company has cloned anthropics/claude-quickstarts. She wants Managed Agents sessions to run on her own machines and needs to know which file explains how to get a demo going and which explains how it is built.

The step-by-step runbook is `managed-agents/self-hosted-sandboxes/CLAUDE.md`. It covers four poller demos, in which a process on the host polls for sessions to run: `docker/`, `docker-memory/`, `archil/` and `openshell/`. Its steps go from checking the host to creating resources, starting the poller and watching a session finish.

For the design, she reads the `README.md` in `managed-agents/self-hosted-sandboxes/` and the `README.md` inside each demo directory. The READMEs explain how the demos are put together, and `CLAUDE.md` says what to do and in what order.